A Claude API response can carry a property for which the Go struct has no field. With the Anthropic Go SDK, you look such a property up by its name in a map whose values are `respjson.Field`, and `Raw()` on the value returns its JSON text. That map, a `map[string]respjson.Field`, is `message.JSON.ExtraFields`, where `message` is a response struct like the one `client.Messages.New()` returns.

```go
fmt.Println(message.JSON.ExtraFields["my_field"].Raw())
```